**Compaction (Claude Code)**

Compaction is the automatic summarization of your Claude Code conversation, which happens when the conversation approaches the auto-compact window. Two things survive it: the project-root CLAUDE.md, which is the persistent instructions file you write, and auto memory, the notes Claude writes for itself. Instructions that you gave only in conversation may not survive.